**Q: When I start a protocol with Anthropic's clinical-trial-protocol skill, I assume the very first thing it wants to know is whether I'm studying a device or a drug. Is that right?**

Yes. Step 1 of the Clinical Trial Initialization Skill, which opens the clinical-trial-protocol workflow in the anthropics/healthcare GitHub repository, tells Claude to settle the intervention type before anything else. The prompt it gives Claude to show the user is:

```
Is this a clinical trial protocol for:
1. Medical Device
2. Drug/Pharmaceutical

Please select (1 or 2):
```

Your answer decides which list of questions follows in Step 2, since devices and drugs each have their own set of items to collect.